**Server-minted handles in MCP**

A server-minted handle is an explicit value that a Model Context Protocol (MCP) server creates so that state can carry from one call to another. It is passed as an ordinary tool argument. Handles became the way to keep cross-call state when specification revision 2026-07-28 removed protocol-level sessions and the `Mcp-Session-Id` header from the Streamable HTTP transport, a change defined in SEP-2567.